**Can the Productboard connector handle recurring chores, or only one-off requests?**

Recurring work is covered, with one condition: the connector has to be paired with a scheduled agent. According to the Productboard connector's listing in the Claude marketplace, that pairing lets Claude take on recurring product ops, and the two examples it gives are creating status updates and flagging stale features. Automating product ops is one of the three uses the listing names for the connector, next to analyzing customer feedback and developing a product roadmap. As with every use of it, a Productboard workspace admin must first turn on MCP access.